An aquarium care assistant looks up fish compatibility and water chemistry on the web. Before each request, the app overwrites old lookups in its own message list with a one-line stub. The developer also wants Claude's reasoning from those conversations to remain usable.

The overwriting puts that at risk. On the Claude API, client-side edits to earlier turns can invalidate the `thinking` blocks in every later assistant turn. Context editing, in beta, does the trimming on the server before the prompt reaches Claude. On models with preserved thinking, such server-side context management never invalidates thinking blocks; the guarantee is tied to that condition. The Python replacement sends the history untouched:

```python
response = client.beta.messages.create(
    model="claude-opus-5-6",
    max_tokens=4096,
    messages=untouched_history,
    tools=[{"type": "web_search_20250305", "name": "web_search"}],
    betas=["context-management-2025-06-27"],
    context_management={"edits": [{"type": "clear_tool_uses_20250919"}]},
)
```

Tool result clearing then swaps the oldest results for placeholder text, and the stub-writing function can be deleted.